Health features in Claude for iOS are in beta, and when health data isn't appearing or seems incomplete, eligibility is the first thing to verify: a Pro, Max, or Ultra plan and a location in the US are both required. The next check is Settings > Health > Data Access & Devices > Claude, where Claude must have been granted access to the relevant data types. Asking Claude about one specific data type, such as resting heart rate, helps confirm which categories it can access.